GitHub setup for Claude Tag has two stages. Linking comes first and happens once for the whole Claude organization, connecting it to GitHub through the Claude GitHub App. Choosing repositories comes second: an admin decides which repositories Claude can use in each workspace and channel. The link doesn't have to be repeated for every workspace or channel; the repository selection is the part made per place.